# Sorting Claude API tools by where their data lives

Two data handling arrangements decide whether a Claude API tool fits a regulated workload. Zero data retention (ZDR, in both its Legacy ZDR and Enterprise Frontier Safeguards, or EFS ZDR, forms) keeps prompts and responses from being stored at rest after the response returns, except to comply with law or combat misuse. HIPAA readiness lets data be retained with safeguards that protect protected health information (PHI). Eligibility is set feature by feature, and EFS ZDR is in beta.

The foundation qualifies under both. Standard calls to the Messages API at `/v1/messages`, fine-grained tool streaming, and the 1M token context window are each ZDR eligible and HIPAA eligible.

Three client-side tools share that status. The bash tool (`bash`) and the text editor tool (`text_editor`) run in your own environment. The memory tool (`memory`) uses client-side storage, so you control how long its data is kept.

The code execution tool (`code_execution`) sits at the other end. It runs in persistent containers, its container data is retained for up to 30 days, and it is eligible for neither arrangement. A developer who wants commands run while staying inside ZDR or HIPAA readiness can use `bash` in their own environment.

Two features fall in between. Context editing, requested with `context_management`, applies tool use clearing and thinking clearing in real time; it is ZDR eligible but not HIPAA eligible. Async tools, meaning the wait tool or tool results with `status: "running"`, have the same split: yes for ZDR, no for HIPAA. They add no storage of their own when no message thread is involved. Once they run on a message thread (`thread`), which is not ZDR eligible, the thread's retention governs the entire conversation, including calls that are still running.